A general counsel, Ahmed, has just finished telling his assistant where community legal skills may come from, and a new colleague starting Monday will need the same information. He had no written list to begin with. The Legal Builder Hub plugin's cold-start-interview skill covers this case. If the user didn't upload a registry list (a list of the community-skill registries they watch), the skill tells Claude to make an offer after the five profile questions: "Want me to write your watched registries and update preferences up as a standalone policy note you can share with your team?"

The note carries the same content that is saved to the practice profile. It is formatted so that teammates or a new builder can see which sources are trusted and how updates should be handled. Ahmed can accept and hand the note to his colleague.